**Need higher rate limits on Claude Platform on AWS. What's the process?**

Use the request form in the Claude Console, which also handles requests for a higher usage tier:

1. Sign in to the Claude Console with the Admin role.
2. Open `platform.claude.com/spending/rate-limits` and click **Request higher limits**.
3. Complete every field of the form.
4. Click **Send request**.

Anthropic support reviews what you sent and answers at the contact email address you entered. Your organization can send one request every 24 hours, so include everything you need the first time. The form needs two IAM actions on your principal, and organizations with HIPAA readiness, Zero Data Retention, or customer-managed encryption keys can't use it.